**What a user can do with a form from an MCP server**

A user shown a form by an MCP server has three ways out: submit it, explicitly refuse, or dismiss it by escape or a click elsewhere. Only submission gives the server data, in a `content` field that has been validated against the requested schema; the other two outcomes leave `content` absent. In the three-state elicitation response described by Anthropic's `build-mcp-server` skill, these outcomes are named `accept`, `decline` and `cancel` respectively.